A data platform lead is planning AI helpers for her customers and asks whether any database company uses an AI coding tool to build such helpers. ClickHouse does, according to co-founder and CTO Alexey Milovidov in "The Claude Code guide for startups" (August 20, 2026). He said ClickHouse built its own AI agents into its product for teams to interact with directly, including an agent in the SQL console and an AI SRE (site reliability engineer). ClickHouse uses Claude Code to build and iterate on those agents themselves. Milovidov summed up the result: "The tooling that powers our customers' AI experiences is, in part, built with AI." The guide cites ClickHouse under Rule 5, "Prototype, dogfood, productionize."